# Troubleshooting: effort settings do nothing for a custom model ID

**Applies to:** Claude Desktop on third-party (3P), for `inferenceModels` entries whose ID is an alias or another name of your own.

**Symptom:** The per-model cap `maxEffort` or the default model's starting level `defaultModelEffort` seems to be ignored, or no effort level is sent for the model.

**Collect evidence first.** Open **Help > Troubleshooting > Generate Diagnostic Report**, click **Export to file**, and open the `.zip` file that it saves. Two files in it report on `behavesAs`, the field that names the Claude model behind an ID.

**Cause 1: the `behavesAs` value was rejected.** Look under `Parse errors` in `managed-config.txt`. The message `behavesAs dropped: not an accepted value` means that the value isn't a model ID. Replace a family name such as `sonnet` with a full ID such as `claude-sonnet-5`. A working value shows up in `model-selection.txt`, where the entry's `behavesAs` line reads `(the picker offers that model's options)`.

**Cause 2: no `behavesAs` on Amazon Bedrock or Google Cloud's Agent Platform.** Before version 20.24353.0, Claude Desktop might not send an effort level to these two providers for an ID that it can't identify. When that happens, `maxEffort` and `defaultModelEffort` both have no effect. Add `behavesAs` to the entry to make both apply.

**Cause 3: a dotted version on an older device.** Before version 4.16336.0, sessions read `acme-claude-sonnet-4.6` as Claude Sonnet 4 and send no effort level. Write the version with hyphens, as in `acme-claude-sonnet-4-6`, for as long as any device runs a version earlier than 4.16336.0.